Before PHP code can send anything to the Claude API, it has to supply an API key. One way is to keep the key in an environment variable called `ANTHROPIC_API_KEY`, read it with `getenv()`, and pass the result as a named argument called `apiKey`:

```php
use Anthropic\Client;

$client = new Client(apiKey: getenv('ANTHROPIC_API_KEY') ?: 'my-anthropic-api-key');
```

The string after `?:` is only a placeholder for a real key. The class being constructed is `Anthropic\Client`, the client of the Anthropic SDK for PHP.